**Which flag marks a server tool call as still pending?**

No flag exists. In a Claude Messages API response with `stop_reason: "tool_use"`, a waiting server tool call is a `server_tool_use` or `mcp_tool_use` block that has no result block. Nothing else in the response marks it. This happens when Claude calls a server tool in parallel with a client tool, one that your code runs, and the API returns so that you can run yours first.

To identify a waiting call, match IDs. After a server tool runs, its result block, such as `web_search_tool_result`, holds the call's `id` in its `tool_use_id` field. A call whose `id` no result block references is still waiting. With programmatic tool calling, the same shape instead means that code in `code_execution` is paused for your results.